A weather app or a tool for accessing email builds up no server-side state while handling a call. When such a Model Context Protocol (MCP) tool turns out to need more information from the client, the server can simply begin again from scratch after receiving it. SEP-2322, the Multi Round-Trip Requests proposal created on 2026-02-03, calls tools of this kind ephemeral.